Two practical questions come up when mounting a private GitHub repository on a Claude Managed Agents (beta) session: where the files land and how access is granted. The location is `/workspace/<repo-name>` unless you set `mount_path` (Java, PHP: `mountPath`; C#, Go: `MountPath`). Access comes from a personal access token that can reach the repository, as with any mount, passed in `authorization_token` (Java, PHP: `authorizationToken`; C#, Go: `AuthorizationToken`). In Python:

```python
resources = [
    {
        "type": "github_repository",
        "url": "https://github.com/org/repo",
        "mount_path": "/workspace/repo",
        "authorization_token": "ghp_your_github_token",
    },
]
```